Session creation is the final setup step for a workload authorization grant (WAG), the Claude Managed Agents beta (Claude API, by request) through which an agent calls an MCP server as itself. The step has nothing WAG-specific in it. You reference the vault that holds the `wag` credential when you create the session, the same way you would reference any vault. Two things come earlier: adding the credential to the vault, and registering your organization's issuer URL with the MCP server's authorization server.